A refactoring job that is worth $25.00 to you and no more can have that ceiling enforced by the platform. With Claude Managed Agents, a beta enabled by the header `anthropic-beta: managed-agents-2026-04-01`, the ceiling belongs to the session and is written into the raw HTTP request that creates it, `POST https://api.anthropic.com/v1/sessions`. Express the figure in cents, put it in quotes, and name USD as the currency. The field that carries all this is `budget`, and the limit is measured at list prices:

```json
"budget": {"type": "limit", "max_list_cost": {"amount": "2500", "currency": "USD"}}
```